When the customized outbound caller ID phone numbers of a Zoom Phone site need managing, three operations cover the job. Adding numbers is `addSiteOutboundCallerNumbers`, sent as `POST`. Removing numbers is `deleteSiteOutboundCallerNumbers`, sent as `DELETE`. Listing them is `listSiteCustomizeOutboundCallerNumbers`, sent as `GET`. Each one targets the same site-scoped endpoint of the Zoom Phone API, `/phone/sites/{siteId}/outbound_caller_id/customized_numbers`, as listed in the Zoom plugin's `phone.md` reference file.